**Briefing: Ramp and Expensify in Small Business plugin reports**

*Purpose.* The report-builder skill in Anthropic's Small Business plugin turns to Ramp and Expensify for card spend, expense categories, receipts and reimbursements. Both help with expense-side reports, and both can reveal spend that has not yet reached the accounting books.

*What Ramp adds.* According to the skill, Ramp holds real balances for business and treasury accounts, including their history. It also offers vendor bill detail and natural-language spend analytics. Ramp has write actions too, namely approving or rejecting a bill and marking a bill ready to sync. Those belong to a different skill, `ap-processor`, and a report never performs them. For reporting, Ramp is read only.

*What Expensify adds.* Expensify is a read-only search. It returns expense reports, individual expenses, invoices, trips, totals grouped by category, and approval-state statuses. Whether an expense has a receipt is a first-class filter, so "expenses over USD 75 with no receipt attached" is a query that works and that the skill counts as a useful report.

*The overlap to manage.* Reimbursements show up in both systems. The skill instructs Claude to choose one of them as the reimbursement source for a given report, name that choice, and draw on the other only for detail it alone holds. Payment processors such as Stripe and PayPal follow the same rule.

*How the calls go out.* Ramp, Expensify and every other source are queried in a single parallel batch. Reports commonly touch four or five systems, and the skill warns that serial pulls stretch a thirty-second skill into a two-minute wait. If a call fails, the failure is recorded internally and appears in the report appendix, never mid-stream.